**Q: I'm new to this. I assume that adding LZ Virtual Mail to Claude is all I need, with no separate LegalZoom account. Have I got that right?**

No, a LegalZoom Virtual Mail account is required. LZ Virtual Mail lets you find, understand and manage in Claude the postal mail that LegalZoom Virtual Mail digitizes, and it needs that account to work. Having the account also doesn't mean every feature applies in every case. Some features depend on four things: your account, your plan, your verification status and the actions available for each mail item. Because of that last condition, what you can do may differ from one piece of mail to the next.